**Q: New here. When an external plugin's commit SHA goes out of date in the anthropics/claude-plugins-community marketplace, does anything in CI deal with it? And what access would that need?**

The `bump-plugin-shas` composite action handles this, and its role among the repository's three CI actions is the maintenance loop. It first discovers external SHAs that have gone stale. It then validates inline at the new HEAD, and it opens one pull request.

Two permissions are required, `contents: write` and `pull-requests: write`, which makes it the only one of the three actions with write access; `validate-plugins` and `scan-plugins` need just `contents: read`. No secret is involved. Keep in mind that the README of anthropics/claude-plugins-community declares the repository deprecated, with archiving and deletion to follow.